Looking for the least expensive way to run bulk asynchronous work on Claude? Keep each prompt at 100,000 tokens or fewer and the Batch API's lowest listed price is $0.05 input and $0.25 output per million tokens, on Claude Haiku 5.5. A prompt beyond that length costs five times as much on the same model, $0.25 and $1.25. By comparison, the single listed batch price of $0.50 and $2.50 belongs to Claude Haiku 4.5.